Prompt evaluation is best understood before prompt engineering techniques are applied to a Claude prompt. Evaluation, the automated measurement of a prompt's effectiveness, provides the foundation for measuring improvements. Once effectiveness can be measured reliably, a developer can experiment with different approaches to writing the prompt and know definitively which of them work better.